**I'm new to srt. What would a config look like that lets a script write in my project but keeps it off my SSH keys, my `.env` file and my secrets folder?**

The README of Anthropic Sandbox Runtime (`srt`) gives a recipe for restricting a command to specific directories:

```json
{
  "network": {
    "allowedDomains": [],
    "deniedDomains": []
  },
  "filesystem": {
    "denyRead": ["~/.ssh"],
    "allowWrite": [".", "src/", "test/"],
    "denyWrite": [".env", "secrets/"]
  }
}
```

It leaves `allowedDomains` empty, so no host is allowlisted. `denyRead` blocks reading `~/.ssh`, and `allowWrite` names the current directory, `src/` and `test/` as writable. Note that `.env` and `secrets/` appear under `denyWrite`, which guards them against writes; the only path this recipe lists under `denyRead` is `~/.ssh`.